Umpires in an amateur baseball league consult a rules agent between pitches, so slow answers are useless. The developer has four candidate models and a self-hosted Claude Managed Agents server on the `anthropic` provider: Claude Opus 4.6, Claude Opus 4.8, Claude Opus 5 and Claude Fable 5.2.

Fast mode, requested by setting the agent's `speed` to `"fast"`, is the feature to use, and it narrows the list. With `anthropic`, or a model gateway in the `anthropic-messages` format, the server accepts fast mode by default for Claude Fable 5.2, Claude Opus 5.5 and Claude Opus 5.

The other two candidates drop out for different reasons. Claude Opus 4.6 accepts the setting but runs at standard speed. For Claude Opus 4.8 the server refuses it, as the Claude API does. Behind a gateway, also confirm that the provider serves the chosen model in fast mode, or turns can fail.